A documentary editor has worked through much of a course on AI in creative work and now has a folder of separate exercises. He wants a single page he can consult when a new project arrives.

The "Your Personal AI Use Policy" exercise in Claude Academy's AI Fluency for Creative Work course produces that page. It belongs to the "Putting It All Together" lesson and assembles everything he has built into one living policy. The steps are:

1. Decide the role AI plays across his modes of work.
2. Set his disclosure commitments by audience.
3. Name the triggers that will make him revisit the policy.
4. Stress-test the policy against three real situations.
5. Sign it.

The stress test comes before the signature, so he checks the policy against real editing situations before he commits to it.